# Troubleshooting: missing methods and mismatched types in the Anthropic Rust SDK's beta organization resources

These entries apply to the Anthropic Rust SDK (anthropic-sdk-rust) and to resources under `client.beta().organization()`, all of which are beta.

**Symptom: `spend_limits().create(...)` or `spend_limits().update(...)` does not compile.**
Neither method exists. The resource has `retrieve`, `list`, `delete` and `set`, and `set` is the one that writes a spend limit. Pass it `SpendLimitSetParams`; it issues `POST /v1/organizations/spend_limits` and resolves to `BetaSpendLimit`.

**Symptom: `rbac_roles()` has no `create`, `update` or `delete`.**
The resource for role-based access control (RBAC) roles only reads. `list(RbacRoleListParams)` fetches `Page<BetaRbacRole>` from `GET /v1/organizations/rbac_roles`, while `retrieve(RbacRoleRetrieveParams)` fetches one `BetaRbacRole` from `GET /v1/organizations/rbac_roles/{rbac_role_id}`.

**Symptom: `analytics().usage_report().retrieve(...)` is not found.**
Both usage report resources carry `list` and nothing else. With `UsageReportListParams`, `usage_report().list` calls `GET /v1/organizations/analytics/usage_report` for a `Page<BetaAnalyticsUsageReportTimeBucket>`. With `UserUsageReportListParams`, `user_usage_report().list` calls `GET /v1/organizations/analytics/user_usage_report` for a `Page<BetaAnalyticsUsageUsersItem>`. The two parameter types belong to different methods, so check that you passed the matching one.

**Symptom: `match` arms that approve or deny a spend limit increase request have incompatible types.**
The cause is in `spend_limits().increase_requests()`, where the two actions have different results:

| Method | Endpoint | Result |
| --- | --- | --- |
| `approve(IncreaseRequestApproveParams)` | `POST /v1/organizations/spend_limit_increase_requests/{spend_limit_increase_request_id}/approve` | `IncreaseRequestApproveResponse` |
| `deny(IncreaseRequestDenyParams)` | `POST /v1/organizations/spend_limit_increase_requests/{spend_limit_increase_request_id}/deny` | `BetaSpendLimitIncreaseRequest` |

Process each result inside its own arm instead of returning both into one variable.